**Go SDK v2 (Claude API 2026-10-21): my event switch won't compile because the agent message type constant is gone. What replaces it?**

Use the plain string. Version 2 of Anthropic's Go SDK removed the single-member enum types on required fields, including those on beta Managed Agents events.

```go
// Before
switch event.Type {
case string(anthropic.BetaManagedAgentsAgentMessageEventTypeAgentMessage):
}

// After
switch event.Type {
case "agent.message":
}
```

Check your own declarations too. If a variable, struct field, or function parameter named one of the removed enum types, give it the field's new type from the `shared/constant` package, for example `constant.AgentMessage`. When you need the value of such a type, call `constant.ValueOf[constant.AgentMessage]()`.